Tomás runs finance at a company being bought by a fund. The buyer's projection shows year-end cash that doesn't match what he gets by adding the year's movements to the opening figure, and he wants to know what such a projection should be tested for.

The lbo-model skill, in the model-builder plugin of Anthropic's financial-services GitHub repository, gives Claude a checklist to run on a finished LBO (Leveraged Buyout) model. Where the model has a cash flow statement, it checks that the statement starts with the correct income figure, that non-cash items are added or subtracted appropriately, and that working capital changes carry the correct signs. It also checks the identity Tomás tried: Ending Cash = Beginning Cash + Net Cash Flow.

Supporting roll-forward schedules get a parallel test. Each must balance as Beginning + Changes = Ending and link correctly to the main statements.